**Q: I'd like Claude Code to check with me before it searches my `docs` folder. Should I add ask rules for `Grep(docs/**)` and `Glob(docs/**)`, or is there one rule for both?**

One rule handles both: `Read(docs/**)`. Path rules intended for the Glob or Grep tool have to be written as `Read` rules in Claude Code, since `Grep(docs/**)` and `Glob(docs/**)` are accepted but never matched against a search.

```json
{
  "permissions": {
    "ask": ["Read(docs/**)"]
  }
}
```

There is a gap you should know about. As an ask rule, `Read(docs/**)` prompts you when Claude calls Grep or Glob on a path that matches the pattern. If Claude searches a working directory above `docs` and the results include files from `docs`, no prompt appears.